Is Claude's built-in resilience enough for a chatbot that serves customers? Anthropic's position is that Claude withstands misuse, off-scope questions and inappropriate responses by nature, yet a customer service deployment should still take further steps to prevent them. Those further steps apply to what users send in and to what the chatbot sends back, and they are called input and output guardrails.